**My integer parser crashed on `"period_to_date_spend": "12050.5"` from the Claude API. Aren't spend values whole cents?**

Limit amounts are integers, but this field can be fractional. `period_to_date_spend`, found in a `spend_summary` (a member's row of the effective-limit report), is the member's spend so far in the current period. It is a non-negative decimal string in the minor unit of `currency`, cents for USD, and it may carry up to three decimal places because metered usage is not rounded to whole cents. Parse it as a decimal: `"12050.5"` is 12,050.5 cents. Treat zero with care too, since the field reads `"0"` when the spend reading is temporarily unavailable, so `"0"` does not always mean the member spent nothing.